# Troubleshooting: surprises in a first self-hosted Claude Managed Agents session

These entries apply to the self-hosted Claude Managed Agents development stack on Docker Compose, used through the `ant` CLI.

**`ant apply` prints a `404` error.** The warning reads `could not determine the organization and workspace`. Nothing needs fixing: against a self-hosted server the CLI prints it first and then goes on to create the agent.

**The server calls itself rather than the Claude API.** The cause is a `docker compose up` issued in a terminal where `ANTHROPIC_BASE_URL` and `ANTHROPIC_API_KEY` were exported to point at the local server. Compose forwards those values to the server. Run `docker compose up -d` again from a terminal where they are not set, and from then on dedicate one terminal to `docker compose` and another to `ant`.

**The list of sandbox containers is empty.** Sandbox containers are where the agent's tools execute, and this command shows them:

```bash
docker ps --filter label=cma-server.sandbox
```

No rows can be a normal result. Roughly one minute after a turn finishes, its container exits, and a fresh one starts when the session receives its next message. Ask the agent to run `hostname` again, and repeat the listing while the reply is in progress.

**You pressed Ctrl+C in the chat and fear that the session ended.** It did not. The chat view that `ant beta:sessions connect "$SESSION_ID"` opens can be left with Ctrl+C while the session stays running.